**`cache_creation_input_tokens` as a sign of a wasted automatic breakpoint**

In the `usage` object of a Claude API response, `cache_creation_input_tokens` counts tokens written to the prompt cache and `cache_read_input_tokens` counts tokens served from it. Together they expose an automatic caching breakpoint that has landed after a unique per-request tail. The signature is that `cache_creation_input_tokens` shows up on every request while `cache_read_input_tokens` never covers the full shared prefix. Moving to an explicit `cache_control` marker at the end of the shared portion corrects the placement.